To turn Simulive on, switch VoIP off or remove the report feature in a Zoom Meeting SDK Web Client View integration, a developer has to opt in, because none of these changes applies by default. The Client View skill of the Zoom plugin for Claude documents one boolean per change on `ZoomMtg.init()`: Simulive is controlled by `isSupportSimulive`, VoIP by `disableVoIP` and reporting by `disableReport`. Each is `false` unless set.

```javascript
ZoomMtg.init({
  leaveUrl: '/meeting-ended',
  isSupportSimulive: true,
  disableReport: true
});
```